Change reviews at a bicycle-sharing company ask one question of every proposal: what else does this touch? The proposal on the table is to have stored data for a station-rebalancing assistant on Claude Platform encrypted with a key from the company's Azure Key Vault, and its author has listed encryption as the only effect.

The list is missing an item. Attaching a customer-managed encryption key (CMEK), which Anthropic uses to encrypt certain data at rest, can turn on a separate feature called Access Transparency. Its scope can be the whole organization or one workspace, so the effect may reach beyond the rebalancing assistant's own workspace. The author adds Access Transparency to the review and finds out which scope applies before attaching the key. The timing matters because an attached key can't be removed or replaced.